**I'm an owner of our organization in Claude for Government, so I figured I'd automatically get into the tenant admin portal too. Why can't I open it?**

Being an organization owner doesn't grant tenant-level access. Only tenant administrators can open the Claude for Government tenant admin portal, the place for agency-wide matters such as sign-in, seats, and spend caps. Tenant administrators are a specific list of people, managed on the portal's **Admins** page, and that list is separate from any role someone holds inside an organization. Your owner role lets you manage your organization's users, seats, and settings in the organization admin portal. To open the tenant portal, your name also has to be on the tenant administrator list.